A test harness that runs the same prompts on `claude-opus-5-6` and `claude-sonnet-4-6` through the Claude API's OpenAI SDK compatibility layer needs two request shapes to get thinking from both. Claude Opus 5.6 falls in the group of Claude 5 and later models and Claude Mythos Preview, where thinking is on by default and no field is sent. Claude Sonnet 4.6, like all other models, needs a budget of 1,024 or more that stays under whichever of `max_tokens` or `max_completion_tokens` is set, written as `{"type": "enabled", "budget_tokens": N}` in the `thinking` field.